# Pull request comments: editing a KMS key and IAM role before first use

**The change:** an infrastructure team proposes edits to the KMS key and one IAM role of an Amazon S3 bucket used for Enterprise Frontier Safeguards (EFS, in beta) customer-owned storage. The bucket passed **Test setup**, the Claude Console's check of the setup, but no workspace uses it yet.

**Comment 1, on "already tested, safe to merge."** The pass isn't final. Anthropic repeats those checks the first time someone selects this bucket for a workspace and saves. Changes to a bucket setting, the KMS key, an IAM role or an AWS organization policy can get it refused then. So can another Anthropic organization's use of part of the setup or, with fixed role names such as `anthropic-efs-ingest`, of this AWS account.

**Comment 2, on the rollback plan.** A refusal brings up a dialog of failed checks. For anything other than "Another organization's External Storage", fix the cause and save again, and ask the Anthropic account team when the cause is unclear. With a bucket under **Safety Case and Transcript storage**, no listed checks and no mention of Human Review, treat it as a refusal under that setting.

**Comment 3, on that setting.** Our roles aren't fixed-name, so we fix the listed checks and save again. Escalate if the lone failure is the "Another organization's" check, or if the message says the bucket can't store Cases and transcripts or storage can't be attached for transcripts yet.

**Comment 4, on blaming the template.** If **Test setup** ever reports "Anthropic could not assume the verify role" while the AWS setup and command are right, look for an organization policy that blocks Anthropic. One policy can fail every check, and the setup files then stay unchanged. A bucket name edited in the dialog's command goes to the account team.